"Skip all approvals," or Skip, is the Claude in Chrome permission mode that was formerly called "Act without asking." In it, Claude doesn't pause to ask for approval, and nothing checks its actions automatically. One exception exists: Claude is built to ask before each use of a connector tool that the user has set to "Always ask." Skip should be used only when the user completely trusts every action, connector, file, and app involved in the task.